To get an MCP App's scripts, images, and API calls working in the Claude iOS app, the access rule has to depend on a header that WebKit actually sends. `Referer` doesn't qualify, since WebKit on iOS drops it from cross-origin subresource requests. The header that does arrive is `Origin`, and its value for an MCP App falls under `claudemcpcontent.com`. Other connectors' MCP Apps match `*.claudemcpcontent.com` too, so leave out `Access-Control-Allow-Credentials` and restrict that rule to public files or to an API that demands an app-supplied token on every request and answers with `Cache-Control: no-store`.